**When the agent goes direct or uses an earlier proxy**

The Claude Code engine in Claude Desktop on 3P, called the agent, can end up on a direct connection, or on the most recent `http://` or `https://` proxy named for the inference endpoint since launch, even though the OS or proxy auto-configuration script returned a proxy. This happens when the returned proxy is of a type that the app skips. Only the `http://` and `https://` schemes are given to the agent, and the skipped type is SOCKS.